If Claude stays silent in a Slack group DM, there are two causes worth checking. The people in the conversation are one, since the set of participants can determine whether Claude responds. Admin configuration is the other, because admins can use settings that keep Claude from answering in group DMs. Both apply to Claude Tag, Anthropic's Claude agent in Slack, so adding Claude to a group DM does not by itself guarantee a reply.